Every function in a veterinary clinic's scheduling bot begins with cleanup code that converts and checks the arguments Claude sent before an appointment is touched. The developer would prefer that the arguments arrive in the right form.

Strict tool use on the Claude API does this. Setting `strict: true` on a tool definition makes Claude's tool inputs follow the tool's JSON Schema, so the functions get correctly typed arguments. On a supported model such as `claude-opus-5-6`, the tool in a Python request looks like this:

```python
{
    "name": "find_slot",
    "description": "Find an open appointment",
    "strict": True,
    "input_schema": {
        "type": "object",
        "properties": {
            "species": {"type": "string", "enum": ["dog", "cat"]},
        },
        "required": ["species"],
        "additionalProperties": False,
    },
}
```

The guarantee applies when the response's stop reason is `tool_use`. The schema must stay within the supported subset of JSON Schema.